`client.organization.plugins.installation_settings.update` is the Python SDK method that sets an installation setting for an organization-owned plugin through the Claude Enterprise Plugins API. Its first, positional argument is the target, such as a group's `rbac_group_` ID. The plugin ID and the preference follow as the keyword arguments `plugin_id` and `installation_preference`. The key needs the `write:plugins` scope.

```python
client = anthropic.Anthropic()

setting = client.organization.plugins.installation_settings.update(
    "rbac_group_01F3xQqQzXyWvUtSrQpOnMlK",
    plugin_id="plugin_01Hq3vX8kZcN2mB7pR4tY9wL",
    installation_preference="available",
)

print(f"plugin_id: {setting.plugin_id}")
print(f"installation_preference: {setting.installation_preference}")
```